# Worked Example: Reviewing a Pull Request with a Claude Code Agent Team

A developer wants PR #142 checked thoroughly. One reviewer tends to concentrate on a single type of issue at a time, so she uses an agent team, in which a lead Claude Code session spawns and coordinates teammates. Because the feature is experimental and disabled by default, she first sets `CLAUDE_CODE_EXPERIMENTAL_AGENT_TEAMS=1` in her environment.

**Step 1: divide the review by lens.** All reviewers read the same PR, and each applies a different filter so that their work doesn't overlap.

```text
Spawn three teammates to review PR #142:
- One focused on security implications
- One checking performance impact
- One validating test coverage
Have them each review and report findings.
```

**Step 2: pick the names.** The lead names each teammate at spawn. She adds "Call them security, perf, and coverage" to the instruction so that she can mention them predictably later. The reviewers can message one another by those names as well.

**Step 3: supply the specifics.** Earlier she told the lead how authentication works, but teammates don't inherit the lead's conversation history. The details belong in the spawn prompt:

```text
Spawn a security reviewer teammate with the prompt: "Review the authentication module
at src/auth/ for security vulnerabilities. Focus on token handling, session
management, and input validation. The app uses JWT tokens stored in
httpOnly cookies. Report any issues with severity ratings."
```

**Step 4: collect the results.** As each reviewer finishes and stops, it notifies the lead automatically, with its final answer inside the notification. If a reviewer's turn ends on an API error, the lead receives a failure notice with the error text. After all three are done, the lead synthesizes their findings.